**Command-style requests for Claude**

A command-style request tells Claude to modify code, where a question invites commentary. With Claude's latest models, including Claude 4.6 and later, either of these prompts leads Claude to make the changes:

```text
Make these edits to the authentication flow.
```

```text
Change this function to improve its performance.
```

The following prompt is less effective for that goal, because Claude will only suggest:

```text
Can you suggest some changes to improve this function?
```

The choice matters in tool-using applications on Claude Platform where edits are the intended result.